**Old conversations keep old tool wording**

Version two of a tool description ships on Monday, while users still have chats open from the week before. Those open Claude API conversations should go on receiving version one, and only conversations begun after the release should get version two. The reason is that the application has no block that can alter a tool under its existing name. That limit, and the practice of freezing tool text per conversation, applies to any application that does not use the `inline-tools-2026-09-15` beta.